Some OAuth token endpoints need more than a grant type. When a self-hosted Claude Managed Agents server with the `oauth_exchange` supplier requests a model gateway token, you can add as many as 16 parameters through `inference.credentials.exchange.params`. Additional headers, with quoted values, go in `inference.credentials.exchange.headers`. Neither map has an environment variable, so both belong in the YAML settings file. An endpoint that wants multipart instead of the default `form` needs `inference.credentials.exchange.encoding: multipart`. Space-separated scopes go in `inference.credentials.exchange.scope`.